**Worked example: reading a Plugin installation setting**

An administrator of a Claude Enterprise organization calls the Plugins API's List Plugin Installation Settings endpoint, `GET /v1/organizations/plugins/{plugin_id}/installation_settings`, for an organization-owned Plugin. One item of the `data` array looks like this:

```json
{
  "created_at": "2026-03-14T09:26:53.589793Z",
  "installation_preference": "auto_install",
  "plugin_id": "plugin_01JyHfbRkZvD1gW7oTqXc3Ne",
  "target": {
    "type": "organization"
  },
  "type": "plugin_installation_setting",
  "updated_at": "2026-03-14T09:26:53.589793Z"
}
```

The object is a `PluginInstallationSetting`, and its outer `type` never varies from `plugin_installation_setting`. The `plugin_id` identifies the Plugin that the record concerns.

To learn whose setting this is, look at `target`. Here its `type` is `"organization"`, which stands for every member of the organization, so the record is the Plugin's organization-wide setting. A record belonging to a single RBAC Group would instead show `"type": "rbac_group"` together with an `rbac_group_id` holding the group's ID.

What the target holds is given by `installation_preference`, here `auto_install`. The other named values are `required`, `available` and `not_available`. A program that parses this field should be ready for a string outside those four, since a value the API has no name for yet is returned as stored.

The two timestamps answer different questions. `created_at` marks when this target was first given a setting for the Plugin, whereas `updated_at` marks the latest change to that setting. They are identical in this record. If the preference were changed later, `updated_at` would move and `created_at` would still show the original moment.